**Q: The tool I'd like to use with lead-triage isn't among its connectors. Can Claude write something against the tool's API directly?**

Not by hand-building, but there is a supported route. The lead-triage skill in Anthropic's Small Business plugin describes its named connectors as "the tested paths, not a wall." When the owner wants a tool that isn't connected or listed, Claude is told to offer `build-connector`. It checks the connector directory first and otherwise connects through Zapier, never hand-building against a raw API.

After the connection exists, the tool joins lead-triage like any other optional connector, under the same approval gates. Emails are still only drafted, for instance, and calendar events still wait for the user's approval.